**Checking for waiting sessions from the tab bar**

Your terminal's tab bar can tell you whether any Claude Code background sessions need you. A tab labeled only `claude agents` means no session is waiting for input, while a label like `2 awaiting input · claude agents` gives the number that are. That count comes from agent view, a research-preview feature, which keeps it in the terminal tab title for as long as the view is open.